A label leakage check asks whether the expected answer to an eval case, or a near-paraphrase of it, shows up anywhere the model under test can see. For a Claude eval the places to inspect are the prompt, the few-shot examples, the system message, tool descriptions and any file that the agent can read. Few-shot setups deserve extra suspicion when their examples were copy-pasted from the golden set, the collection of reference answers.